**Q: I had Justin Spahr-Summers down as one of MCP's current Lead Maintainers. Is my list out of date?**

Yes, on that point. Justin Spahr-Summers, co-inventor of the Model Context Protocol (MCP), is listed by the project as Lead Maintainer Emeritus. The current Lead Maintainers, the project's final decision makers, are David Soria Parra and Den Delimarsky.

While you are updating your list, check three more names. Basil Hosmer, Che Liu and Nick Aldridge are each listed as Core Maintainer Emeritus rather than among the current Core Maintainers. That makes four emeritus members of the MCP project in total: one Lead Maintainer Emeritus and three Core Maintainers Emeritus.